**Importing from the right library**

A platform engineer looks after several web applications at an insurance firm. Each project is meant to use a particular set of component libraries, yet imports from the wrong one keep appearing in AI-assisted code. He asks how Claude could know which libraries belong to which project.

Tseha, listed in the Claude marketplace, handles this through package definitions. A package definition says which component packages are assigned to a project. Tseha's listing gives the purpose as "so imports always come from approved sources."

This fits how Tseha is organized, since it is scoped per project, and the assignment of packages is made at the project level. Tseha also supplies import paths as part of its component list. Its tools include `list_projects` and `list_packages`. To put this in place, the engineer would connect Tseha to Claude and sign in.